**Reading and changing Claude Enterprise members through the Admin API**

The Admin API exposes the people in a Claude Enterprise (claude.ai) organization under `/v1/organizations/users`. Requests authenticate with an Enterprise Admin API key, and each key carries scopes, which are named permissions that decide which endpoints it can call. Three member operations build on one another: listing, retrieving and updating.

Listing uses `GET /v1/organizations/users`. Results arrive with the newest additions at the top, and the key needs `read:members`. The same endpoint accepts an `email` filter for finding one person. Letter case is ignored in that comparison, and common variants of an address also count, so a filter of `jane+hiring@example.com` finds the member stored as `jane@example.com`.

Once a member's ID is known, `GET /v1/organizations/users/{user_id}` fetches that single record, again under `read:members`.

Updating is a write. `POST /v1/organizations/users/{user_id}` assigns either `user`, a standard member, or `managed`, a member whose permissions come from the custom roles attached to their groups. The call needs `write:members`, and a change to `managed` also needs `write:rbac_groups`.

With the Python SDK and the key in `ANTHROPIC_API_KEY`, the three operations look like this:

```python
import anthropic

client = anthropic.Anthropic()

for user in client.organization.users.list(email="jane@example.com"):
    print(f"{user.id}: {user.email} ({user.role})")

user = client.organization.users.retrieve("user_01AbCdEfGhIjKlMnOpQrSt")
print(f"role: {user.role}")

user = client.organization.users.update("user_01AbCdEfGhIjKlMnOpQrSt", role="managed")
print(f"role: {user.role}")
```

A key that runs this whole script needs three scopes: `read:members` for the first two calls, and `write:members` together with `write:rbac_groups` for the last.